A value of `"50000"` next to `"USD"` in a Claude Enterprise spend limit row means $500, because the figure is in cents.

```json
{"amount": "50000", "currency": "USD"}
```

The Claude API's List Effective Spend Limits endpoint, which does not support Claude Console organizations, writes effective limits as non-negative integer strings in the currency's minor unit. The limit lives in `amount`. The ISO 4217 code of the organization's billing currency lives in `currency`, which governs both `amount` and `period_to_date_spend`.